**Running Claude at scale**

*Most of our departments are on Claude now. What does the last stretch of the rollout involve?*

Phase 3, Scale and Monitor, shifts you from launch mode to an operating rhythm. Admins take workshops to the remaining departments and set two cadences: a monthly champion check-in and a quarterly governance review. They stand up or formalize an AI Enablement CoE to own the skill library and advanced capabilities. Measurement moves from activity (weekly active users, sessions) to outcomes (time saved, use-case ROI), reported quarterly.

Champions, the departmental power users, handle quarterly curation: promoting winning skills to plugins, archiving stale ones and merging duplicates. They also onboard replacement champions as people rotate, and build plugins and skills enablement into new-hire onboarding.